`prompts/` and `utilities.py` are two parts of the knowledge-wiki quickstart in the `anthropics/claude-quickstarts` repository. The `prompts/` directory contains the prompts for the consolidation agents, the prompt for the lead agent and the prompt for the baseline analyst. The file `utilities.py` contains the functions of the quickstart's notebook, `distill_documents_into_knowledge_wiki.ipynb`.